An administrator at an engineering firm limited Claude to the company's networks last month, so she is surprised to hear that an outside contractor can still open a shared design summary from his own office.

This is expected behavior for IP allowlisting on Claude Enterprise plans, the only plans that have the feature. Artifacts shared outside the organization aren't limited by the allowlist of approved IP addresses. To keep artifacts behind the allowlist, she goes to Organization settings > Artifacts and turns off two settings: External sharing and Email invitations outside your organization. One exception remains after that change. Artifacts that were individually allowed for external sharing stay available outside the allowlist, so if the design summary was allowed that way, the contractor can still open it.